**Assembling the next request after a tool call**

Claude has called a tool, the application has run it, and the next Claude API request must now be put together. If the earlier response involved thinking, particular thinking-related blocks belong in what goes back to the API. The developer also needs to know at which points in the exchange thinking will appear. Claude Platform treats both matters under thinking with tool use, the set of rules for how thinking works in a tool loop.